The Claude Code CLI's `/login` performs a private-network check, and it rejects the public-range AAAA (IPv6) records that an internal AWS load balancer publishes when it runs dual-stack. The example Terraform module that deploys the Claude apps gateway on ECS Fargate, kept in anthropics/claude-code, avoids the problem by giving its internal ALB an IPv4 address type instead of dual-stack, with this setting:

```hcl
ip_address_type = "ipv4"
```